Markifact's GA4 Audit plugin for Claude does more than score a Google Analytics 4 (GA4) property. Its marketplace listing says that the plugin "fixes what it can after your approval." Two limits apply in that wording: the plugin fixes only what it is able to fix, and the fixes come after the user has approved them.